# Exercise set: spot the break under `anthropic` Python SDK 1.x

In version 1.x, the `anthropic` Python SDK replaced `httpx` with its fork `httpx2` as the HTTP layer. Each exercise shows 0.x-era code. Decide what must change, then check the answer.

**Exercise 1**

```python
import httpx
from anthropic import Anthropic

client = Anthropic(http_client=httpx.Client())
```

*Answer.* This fails before any request is sent. An `httpx.Client` or `httpx.AsyncClient` from the old package, given as `http_client=`, raises `TypeError` while the SDK client is being constructed. Build it from `httpx2`.

**Exercise 2**

```python
import httpx
from anthropic import Anthropic, DefaultHttpxClient

client = Anthropic(
    timeout=httpx.Timeout(60.0, connect=5.0),
    http_client=DefaultHttpxClient(proxy="http://proxy.example", transport=httpx.HTTPTransport(retries=1)),
)
```

How many old-`httpx` objects reach the SDK?

*Answer.* Two: the `Timeout` and the `HTTPTransport`. Both must be the `httpx2` versions in 1.x. The same requirement covers `Limits`, `AsyncHTTPTransport` and `MockTransport`, so test code that feeds the SDK a mock transport is affected too.

**Exercise 3**

The file in Exercise 2 has no other use for `httpx`. What is the smallest fix?

*Answer.* Change the first line and leave the remaining lines untouched:

```python
import httpx2 as httpx
```

The name `httpx` now points at the fork, so `httpx.Timeout` and `httpx.HTTPTransport` produce objects that the SDK accepts. This shortcut is meant for modules where the SDK is the sole consumer of `httpx`. A module that also calls other services with `httpx` imports both packages and converts only the objects bound for the SDK.